**The No repository option for Claude Code cloud sessions**

No repository is an option for cloud sessions that was added in Claude Code 2.1.318 on November 4, 2026. It lets a cloud session start without the user picking a repository first. The option was introduced for sessions that run on an Anthropic-hosted environment, and that is the condition under which it applies.